**My agent modified a file in a read-only memory directory using a shell command, and it worked! Did it just corrupt the shared store? Self-hosted Managed Agents.**

The store is intact. For a memory store attached with `access: "read_only"`, the local refusal comes from the `write` and `edit` tools. The `bash` tool isn't stopped from changing files in that directory, which is why the command succeeded.

That edit exists only in the sandbox's copy. It never syncs to the store that Anthropic holds, so other sessions reading the store won't get it. It is also temporary: the next remote change overwrites it. Until that happens the local file differs from the stored version, so don't read a successful shell edit as a saved memory.